Chloe is drafting next quarter's budget for her startup and remembers seeing the price of Sonnet 5 described as a temporary offer in Claude Code. She wants to know whether to plan for that price or expect it to expire.

Claude Code 2.1.243 updated how the price is shown. Sonnet 5's $2/$10 per Mtok pricing, where Mtok means a million tokens, now appears as its standard list price rather than as a limited-time promo. The update was made in two places: the `/model` picker and the bundled `claude-api` skill.

When Chloe opens `/model` in 2.1.243, she sees $2/$10 per Mtok presented as Sonnet 5's regular list price, and the `claude-api` skill describes it the same way.